After downloading a ready-made agent prompt for his Claude-based archive assistant, a newsroom developer named Kofi needs to know which blanks in it his Python code must fill.

The prompt is `hwchase17/xml-agent-convo` from LangChain hub, used in the Claude Cookbook tutorial "Claude RAG agents with LangChain v1" (March 14, 2024, `langchain` 0.1.11). Its template has four variables: `agent_scratchpad`, `chat_history`, `input` and `tools`. One of them, `chat_history`, is a partial variable already set to an empty string. Kofi can see this by displaying the object:

```python
from langchain import hub

prompt = hub.pull("hwchase17/xml-agent-convo")
prompt
```

The output begins with `input_variables=['agent_scratchpad', 'input', 'tools'], partial_variables={'chat_history': ''}`, and the inner template lists all four names. Here `input` is the user's text, `tools` lists tool names and descriptions, `agent_scratchpad` carries tool information, and `chat_history` appears under "Previous Conversation:".